A technical writer at a small agency has finished a page on receiving event notifications from Zoom and asks a colleague what "good enough" means before submitting it. The colleague points to the quality standards in the contributing guide of the Zoom plugin, a partner-built Claude plugin in anthropics/knowledge-work-plugins. Five items on its "Do" list apply directly. Every claim should be verified with official documentation. Code examples must be working and tested. Known limitations belong in a prominent place. Links should go to official resources. Examples should stay simple and practical. The writer reruns her sample code, moves a caveat from a footnote to the top of the page, adds links to Zoom's documentation, and trims a long example down to the lines that show the technique.